Early 2025 marks the launch from which Claude models have powered one vibe-coding platform's app generation engine. The platform is Base44, which lets anyone build full stack applications and websites regardless of technical ability. Anthropic gave this timeline in its July 2026 customer story, noting that the earlier Claude models driving the engine preceded the team's testing of Claude Fable 5.